Self video and remote video get separate classes in the Qt demo from the partner-built Zoom plugin's SDK wrappers guide: `QtPreviewVideoHandler` for the former and `QtRemoteVideoHandler` for the latter. Rendering from YUV to RGB belongs to `QtVideoRenderer`, on-screen display to `QtVideoWidget`, and the main window to `QtMainWindow`. The program's entry point is `zoom_v-sdk_linux_bot_qt.cpp`, and all of these files make up the `videosdk-linux-qt-quickstart` project.